# When Claude Code cannot load a managed policy

Organizations control Claude Code through managed settings, which they deploy as a `managed-settings.json` file, a macOS managed preferences profile, or a Windows registry value. How Claude Code reacts to a failed load depends on why it failed.

**The deployed settings exist but can't be read.** An I/O error is a typical cause. If no other admin source supplies a policy, Claude Code exits at startup instead of running without the policy that the unreadable settings may carry:

```text
Unable to read managed policy settings.
This machine may require organization login enforcement, but the policy file failed to load.
Contact your administrator.

Detail: <source>: <reason>
```

Startup is not the only thing blocked in this state. Sign-in flows, API requests from a session that is already running, and the `claude gateway` server are all refused. Those refusals show a variant of the first line that names `allowedProviders`, the managed list of permitted API providers.

**The operating system denies the read.** A root-only file is one example. This case doesn't produce the exit above. The session starts, and the policies in the denied file are not applied.

**The settings can't be parsed.** Claude Code exits here as well, but with a different message that names the managed source that failed.

Versions before v2.1.285 drew these lines differently. Only sessions signed in with claude.ai or Claude Console credentials exited with `Unable to read managed policy settings.`, and a read denied by the operating system also produced that exit.